**A colleague told me that Claude Code 2.1.348 put `--nested-model-access` on the self-hosted runner back to how it behaved in an earlier release. Did they get that right?**

They did. Claude Code 2.1.348 changed the self-hosted runner's `--nested-model-access` option to work as it did in 2.1.346. In practice, there is no nested model access under server-managed settings, and there is none under Anthropic-managed git either. Claude Code's changelog labels this a breaking change, so it matters to runner operators who use the option together with server-managed settings or Anthropic-managed git.